Ten leads is the threshold at or below which a triage shows the whole list, so a short list reaches the owner with no lead left out of the ranking. Seven sample leads fall under that limit, which is why a seven-lead reference example displays all of them. Anthropic's Small Business plugin calls this the "≤10 rule," and it is part of the plugin's lead-triage skill.